A backend engineer at a logistics company started jobs this week in a billing repo, a routing repo and an internal tools repo, and now she cannot remember which ones finished or where to pick one back up. The sidebar in the redesigned Claude Code desktop app, released on April 14, 2026, addresses this by putting every active and recent session in one place.

From the sidebar she can start work across multiple repos and move between sessions as results arrive. To narrow the list, she can filter by status, by project or by environment. She can also group the sidebar by project, which Anthropic offers as a way to find and resume sessions faster. Grouping would gather her billing sessions together, apart from the routing and tools work.